To pass a token along to Anthropic, the Claude Platform on AWS gateway first has to mint one. It obtains a JWT through a server-side call to `sts:GetWebIdentityToken`. That call relies on an STS feature which all AWS accounts have switched off by default, and which needs turning on a single time per account. The feature's name is outbound web identity federation.